Suppose an MCP server or gateway needs to tell one agent from another so that each gets separate access. A self-hosted Claude Managed Agents server supports this by attaching a signed, short-lived JWT (JSON Web Token) to an agent's MCP calls, with the agent named inside it. You publish the matching public keys, and the receiving system verifies tokens with them. The name of this capability is agent identity.